**Q: I'm new to the Clinical Trial Forecast skill and found a prompt called forecast_scope.md. What is it for?**

A: That prompt sets up the forecast. The Clinical Trial Forecast skill, in Anthropic's anthropics/life-sciences GitHub repository, estimates the probability that a registered clinical trial meets its goal. Its `forecast_scope.md` prompt has Claude prepare a probability-of-technical-success forecast for one registered trial by writing a file named `project.json`. This step replaces the project configuration that a person would otherwise write by hand. Everything the later steps need to know about the trial, the indication, the report and the model comes from what Claude writes in `project.json`.